**Q: I haven't set up any scheduling yet. If I just ask Claude for Manufacturing for the morning report when I get in, I get the same thing as the automated version, yes?**

Yes. Saying "morning report" yourself, at 6:15am for instance, produces exactly the same page as a scheduled run of the morning plant pulse, which is Chain 3 of Claude for Manufacturing. The plugin's README calls this "a legitimate way to start" and claims that it still gives a supervisor ninety minutes back. A scheduled task in Cowork or Claude Code's own scheduling changes who triggers the report, while the page stays the same.